**Worked example: getting Claude to finish a partly completed answer**

Priya is preparing a training handout. She writes this prompt, her request to Claude:

```
Describe the five stages of our onboarding process, listed below,
with one paragraph for each stage.
[list of five stages]
```

Suppose the reply covers stages one through three and ends there. The response is only partially complete, and Priya still needs the last two paragraphs.

Anthropic's recommendation for having Claude resume from its stopping point is to hand over the previous prompt and the previous response while writing the next prompt. Priya builds her follow-up from those two pieces and closes with a new instruction:

```
Here is my previous prompt:
[her original request, with the list of five stages]

Here is your previous response:
[the paragraphs for stages one through three]

Please pick up where this response left off and write the
paragraphs for stages four and five.
```

The labels and the closing sentence are Priya's own wording. The part that follows the recommendation is the inclusion of both the earlier request and the earlier reply.

This follow-up applies a broader suggestion from the Claude Help Center: when Claude's responses come back incomplete or too brief, consider retooling the prompts. Had Priya received all five stages at a single sentence each, her problem would have been brevity instead of incompleteness, and the same advice to rework her prompt would apply.